The operations lead at a bicycle parts wholesaler wants incoming customer messages sorted into the right queues automatically. The sorting rules are full of exceptions, and her team has labelled only a small pile of past messages.

Her problem is classification, the assigning of each item to a category, and the Claude Cookbooks guide "Classification with Claude" is aimed at it. The README of the `capabilities` directory in anthropics/claude-cookbooks says the guide addresses classification tasks especially in scenarios with complex business rules and limited training data, which are her two difficulties.

The guide walks through four stages: data preparation, prompt engineering with retrieval-augmented generation (RAG, a technique for supplying Claude with domain-specific knowledge), testing, and evaluation. A developer on her team begins by opening the guide's directory and following the instructions in its `guide.ipynb` file.